**`default_config` and `configs` in a toolset entry**

`default_config` and `configs` are two keys of an `agent_toolset_20260401` tool entry passed to `ant beta:agents create` (beta, Claude API). The first holds the default permission policy, as in `{permission_policy: {type: auto}}`. The second is a list of settings for individual tools, each identified by `name`. Enable `web_fetch` and `web_search` for a research agent that needs the web; set both to false otherwise.

```yaml
tools:
  - type: agent_toolset_20260401
    default_config: {permission_policy: {type: auto}}
    configs:
      - {name: web_fetch, enabled: true}
      - {name: web_search, enabled: true}
```